**Counting real fixes versus dismissed alerts**

For a quarterly review, a data analyst at a logistics company must report how many closed Claude Security findings were actually repaired and how many were waved through. He has been messaging developers one by one to ask. The Compliance API holds a categorized answer: `claude_security_finding_updated` activities from `GET /v1/compliance/activities` include an optional `resolution_reason`.

```
GET /v1/compliance/activities?activity_types[]=claude_security_finding_updated
```

Five categories exist: "false_positive", "accepted_risk", "fixed", "duplicate" and "other". The field is set only when `action` is "resolved", so a reopening carries no reason. He keeps the resolved records, tallies them by `resolution_reason`, and continues paging until `has_more` is `false`, because a page can hold fewer than `limit` activities while more remain.